Naomi administers Claude Desktop for an engineering consultancy, and she handles it from Anthropic's Enterprise Admin Console. Leadership now wants Claude inside Excel, PowerPoint, Word, and Outlook as well, and she expects to need a second, unrelated place to manage it.

She can stay in the console she already uses. An organization that manages Claude Desktop from the Enterprise Admin Console can manage Claude for Microsoft 365, the Claude add-in for those Office apps, from the Enterprise Admin Console too. The condition is the one Naomi meets: Claude Desktop is managed from that console. Managing the add-in this way has its own requirements, plus steps for admins and steps for members, so she should confirm that her organization meets those requirements before planning the rollout.